While reviewing a pull request for a fitness app, a senior engineer notices a line that sets `top_k` to a custom value in calls to Claude Sonnet 4.6, which writes the daily workout summaries. The author replies that `temperature` and `top_p` are untouched, so a single change should be harmless. The product team counts on those summaries being marked as AI-generated.

One parameter is enough to matter. On Claude Opus 4.6, Claude Sonnet 4.6, Claude Opus 4.5, Claude Sonnet 4.5, Claude Haiku 4.5, and Claude Opus 3 (model access on request), a request that sets any of the sampling parameters `temperature`, `top_p`, or `top_k` to a non-default value might return output without Anthropic's text watermark. The loss is possible rather than certain, but the team can't count on the mark. Since they need it, the reviewer asks that `top_k` be omitted along with the other two.